**Q: Could someone post concrete values for a GitHub agent on Claude Managed Agents in Go? I mainly need the MCP URL and how the model gets written.**

Here is an agent named "GitHub Assistant". It declares GitHub's MCP server under the name `github` at `https://api.githubcopilot.com/mcp/` and runs on `claude-opus-5-6`:

```go
agent, err := client.Beta.Agents.New(ctx, anthropic.BetaAgentNewParams{
    Name: "GitHub Assistant",
    Model: anthropic.BetaManagedAgentsModelConfigParams{
        ID: "claude-opus-5-6",
    },
    MCPServers: []anthropic.BetaManagedAgentsURLMCPServerParams{{
        Name: "github",
        URL:  "https://api.githubcopilot.com/mcp/",
    }},
    Tools: []anthropic.BetaAgentNewParamsToolUnion{
        {OfMCPToolset: &anthropic.BetaManagedAgentsMCPToolsetParams{
            MCPServerName: "github",
        }},
    },
})
```

Notice that `Model` takes a struct, `anthropic.BetaManagedAgentsModelConfigParams`, with the model name in its `ID` field. The call sits in the beta namespace, `client.Beta`. No GitHub token appears here, because credentials for that URL come from a vault that you attach later, at session creation.